**My YouTube videos get loads of comments and I never have time to read them properly. Can the vidIQ plugin for Claude pull anything useful out of them?**

Yes, that is the job of vidiq-comment-insights, one of the components included in the vidIQ plugin. It searches YouTube comments for four kinds of material: viewer phrases, questions, objections, and desired outcomes. What it finds is deidentified. Transcripts play a supporting role, serving as creator context for the comments. The plugin's listing in the Claude marketplace names the intended uses as audience research, hooks, titles, scripts, or offers. A question that viewers ask in the comments, for example, could inform the hook or title of a later video.